**Matching Context7 documentation to a project's library version**

A project built on a particular release of a library calls for documentation written for that release. With Upstash's Context7 plugin for Claude Code, the available versions can be seen in the results of the library-search tool `resolve-library-id`, and the one that fits the project can be chosen from them. The chosen version then becomes part of the identifier: for Next.js v15.1.8, the result is `/vercel/next.js/v15.1.8`, a Context7 library ID with its version included.